**Q: A plugin is installed fine in Claude Desktop, but the connector bundled inside it never connects. I thought the member connector setting only concerned Claude Code?**

It reaches further than that. In Claude for Government, **Member-added connectors** also governs connectors delivered inside plugins in Claude Desktop (version 2.2553.0 or later). A plugin's connector can connect in only two cases: the setting is **Any connector**, or the setting is **Only these** and the connector is listed there. For Chat and Cowork, the listing has to be by server URL. The default value, **None**, meets neither case. Look for the setting on the **Connectors** card of the admin portal's **Config** page; it takes effect once your agency has the **Claude Code** section.